**Lab exercise: one parameter, four questions**

This lab uses the Anthropic Python SDK and the Messages API on the Claude API. Read the program, then work through the questions.

```python
client = anthropic.Anthropic()

response = client.messages.create(
    model="claude-opus-5-5",
    max_tokens=4096,
    speed="fast",
    messages=[
        {"role": "user", "content": "Draft a changelog for these commits"}
    ],
)

for block in response.content:
    if block.type == "text":
        print(block.text)
```

**1. Which line opts in to fast mode, and how far does it reach?** The argument `speed="fast"` does, and it covers this request. Certain models also require the `fast-mode-2026-02-01` beta header in Messages API requests, so check the model before reusing the code.

**2. What should a benchmark measure?** Output tokens per second. Fast mode offers up to 2.5x the standard rate, and you pay premium pricing for it. A benchmark of time to first token would measure something fast mode is not meant to improve.

**3. Must the organization apply for access first?** Not for Claude Opus 5.5, Claude Fable 5.2 or Claude Mythos 5.2. These three come with a default fast mode rate limit in the Start, Build and Scale usage tiers. An organization still in the Evaluation tier can use fast mode with them only after moving to one of those tiers.

**4. Which other values of `model` support fast mode?** Besides `claude-opus-5-5`, the supported IDs are `claude-opus-5`, `claude-opus-5-6`, `claude-mythos-5-2` and `claude-fable-5-2`. Their status is not uniform. Claude Opus 5 has fast mode as a research preview, and Claude Opus 5.6 has it on Claude Models on Google Cloud (Anthropic managed) and Claude Models on Google Cloud (Google managed).